Microsoft Foundry belongs to a group of five platforms where the Messages API is the only API listed with support for streaming refusals, the early stop that a safety classifier applies to a streaming Claude response. The other four are Amazon Bedrock, Amazon Bedrock (bedrock-runtime), Claude Models on Google Cloud (Anthropic managed) and Claude Models on Google Cloud (Google managed). On all five, the Messages API status is Available for all models. The Managed Agents beta for this behavior is listed for the Claude API and Claude Platform on AWS instead.